**Budgeting question: 6 subtasks in a Workflow call means 6 subagent runs?**

Plan for 12, assuming all 6 fit under `MAX_TOTAL_SUBTASKS`. Anthropic's Python orchestration mode example for the Claude API gives each subtask its own verifier, so N accepted subtasks dispatch N subtask prompts plus N verification prompts. Prompts already recorded in the result journal return their stored answer instead.

```python
with concurrent.futures.ThreadPoolExecutor(max_workers=MAX_CONCURRENT) as pool:
    results = list(pool.map(run_one, subtasks))
    verify_prompts = [
        verify_prompt_for(task, result) for task, result in zip(subtasks, results)
    ]
    verdicts = list(pool.map(run_one, verify_prompts))
```

One thread pool serves both waves, with `MAX_CONCURRENT = 10` capping how many run at once. Verification begins only after every subtask result is in. Fan-out multiplies token usage, so reserve the mode for work that justifies the cost.